**During code review a colleague flagged that our Python calls to the Claude API never set an API version. Is that a bug on our side?**

Not if the calls go through the Anthropic Python SDK. The SDK adds the `anthropic-version` header by itself, and the value it sends is the API version that belongs to the major version of the SDK you have installed. A client created with a plain `Anthropic()` is therefore already sending the header.

You are able to replace the value, either with default headers on the client object or on an individual request. Be careful before doing so: overriding default headers might result in incorrect types and other unexpected or undefined behavior in the SDK. Unless you have a specific need, tell your colleague that the SDK handles it.